**Keeping 1M context with Sonnet on the Max plan in Claude Code**

Max plan subscribers who relied on a Sonnet model with 1M context in Claude Code were told on February 19, 2026 to change models using `/model`. Sonnet 4.6 had gained 1M context and was the model to choose. The reason, announced in Claude Code 2.1.49, was that the Max plan was dropping Sonnet 4.5 with 1M context in favor of Sonnet 4.6.